**Reference sheet: Canopy's shared types and the routes that use their schemas**

Canopy, a JIRA-like project management app, is specified in `prompts/canopy/BUILD_PLAN.md` in the archived repository `anthropics/riv2025-long-horizon-coding-agent-demo` (built for the AWS re:Invent 2025 demo). Its `shared/src/types.ts` exports these TypeScript types, each inferred from a Zod schema:

| Group | Exported types |
|---|---|
| Common | `IssueType`, `Priority`, `SprintStatus`, `StatusCategory`, `Pagination`, `ErrorResponse` |
| Project | `CreateProject`, `UpdateProject`, `Project` |
| Issue | `CreateIssue`, `UpdateIssue`, `Issue`, `BulkUpdateIssues` |
| Sprint | `CreateSprint`, `UpdateSprint`, `Sprint` |
| Board | `BoardColumn`, `Board`, `UpdateBoard` |
| Comment | `CreateComment`, `Comment` |
| Search | `SearchQuery`, `SearchResult` |

Many of the underlying schemas reappear in `shared/src/endpoints.ts`, the route map that links each API route to its request and response schemas. That file exports an `endpoints` object declared `as const`. An entry lists a `method`, a `path`, a `body` or `query` schema where the route has one, and a `response` schema. Three entries show the variations:

```typescript
bulkUpdate: { method: 'PUT', path: '/issues/bulk', body: BulkUpdateIssuesSchema, response: z.array(IssueSchema) },
addComment: { method: 'POST', path: '/issues/:id/comments', body: CreateCommentSchema, response: CommentSchema },
search: { method: 'GET', path: '/search', query: SearchQuerySchema, response: SearchResultSchema },
```

`bulkUpdate` takes a request body and answers with a list of issues, so its request corresponds to the `BulkUpdateIssues` type. `addComment` also takes a body but returns one comment, pairing `CreateComment` with `Comment`. `search` has no body. Its input arrives as a query described by `SearchQuerySchema`, and its output follows `SearchResultSchema`, the schemas behind `SearchQuery` and `SearchResult`.